**Server-side versions in Managed Agents after a rollback**

Managed Agents versions are stored server-side, so rolling back does not remove the version that regressed. If production returns to v1, v2 remains available under the same agent ID. The team has two uses for it. They can continue iterating on the v2 prompt while production callers stay pinned to v1, or they can treat v2 as a canary, meaning that only a small slice of traffic is routed to it.